**Q: How do I tell what Claude Tag is hooked up to in a given Slack channel?**

Ask it from that channel:

```text
@Claude what can you access from this channel?
```

This checks the channel's connections, meaning the outside apps that Claude can reach from there. It's worth running before you set up request triage, for instance to see whether Claude can reach Google Drive or Notion to read a doc, or Linear or Jira to file tickets. If the channel is missing a connection you want, an admin can add it.